Nadia, an office manager, has let her expense-filing instructions for Claude grow to several screens. They now include a long category list, a report template, and a pasted block of code, and the actual steps are hard to find.

In a Claude plugin, a skill's folder can hold supporting files that are too detailed for `SKILL.md`, the file with the skill's main instructions. There are three folders: `references/` for documentation Claude reads when needed, `assets/` for templates, images, and data files, and `scripts/` for code.

Nadia moves the category list to `references/categories.md`, the template to `assets/`, and the code to `scripts/`. She then mentions each file in `SKILL.md` so Claude knows when to load it:

```markdown
Pick the category from `references/categories.md`.
```

The template and the script each need a similar line of their own.